**`isDesktopExtensionEnabled` default change in Claude Desktop**

`isDesktopExtensionEnabled` is the managed configuration key that governs whether Desktop Extensions, in the `.dxt` and `.mcpb` formats, load in Claude Desktop. Its default went from `true` to `false` in v1.19367.0 on 2026-07-07. After that change, Desktop Extensions no longer loaded unless they were explicitly enabled, so an administrator who wanted them had to set the key to `true`.